**Why the proofreading report costs more than its text**

A publisher's manuscript agent runs a whole-book typo scan in the background, and the report lists one finding per line. Halima counted the tokens in a 300-line report, yet her requests use more input tokens than she predicted.

The gap is expected with async tools on the Claude API, where a slow custom tool first gets a running result (`"status": "running"`) and then a late result, sent afterward under the same `tool_use_id`. The API adds short text of its own to both kinds of result, and that text counts toward input tokens. In a late result, the API adds one or two tokens for each line of output, which comes to 300 to 600 tokens for her report.

Her estimate should include that per-line amount and leave some margin for the text added to the running result. She doesn't write or parse any of it.